**Can a Ruby script in my Agent Skill pull in gems without a separate Gemfile?**

Yes. An Agent Skill can bundle executable scripts in its `scripts/` directory, and a Ruby script there can declare its gems inside the file with `bundler/inline`. Bundler has shipped with Ruby since version 2.6. Require `bundler/inline`, then list the gem source and the gems in a `gemfile` block:

```ruby
require 'bundler/inline'

gemfile do
  source 'https://rubygems.org'
  gem 'nokogiri'
end

html = '<html><body><h1>Welcome</h1><p class="info">This is a test.</p></body></html>'
doc = Nokogiri::HTML(html)
puts doc.at_css('p.info').text
```

Saved as `scripts/extract.rb`, it runs with one command and needs no separate manifest file or install step:

```bash
ruby scripts/extract.rb
```

Pin gem versions explicitly, because this approach has no lockfile. An existing `Gemfile` or `BUNDLE_GEMFILE` environment variable in the working directory can also interfere.